# Design note: a scheduled Cowork task that reads web pages

**Context.** A weekly Cowork task on a user's computer summarizes two web pages. It runs in **Manual** mode in the latest version of Claude Desktop, without an organization-supplied model provider. Earlier versions and cloud tasks can differ, and the fetch prompt isn't on every account.

**Constraint.** A run that begins on its schedule cannot show a fetch prompt, whether or not the user is present. Outside **Skip all approvals** mode, a link that needs approval is left unfetched and the run proceeds without that page.

**Decision.** Both full addresses go into the task's prompt. Links in a scheduled task's own instructions are fetched without asking. The user rechecks them whenever Claude writes or changes the prompt.

**Rejected option.** One proposal was to select **Allow all for this website** once and rely on it. That approval covers later links to the same host name in the task only until Claude Desktop restarts. It excludes subdomains, which count as different websites, and it might cover just the current link if an admin requires a prompt before each fetch. Some prompts lack the button.

**Testing.** A run started with **Run now** can show prompts, and so can any run after the user replies in it. A test of that kind can reveal links that a scheduled start would skip.

**Handling test prompts.** The user reads the full address shown, since it can carry information from the task to the site. An approved site may redirect Claude to another site with no further prompt.